Claude Design, Anthropic's product for building visuals with Claude, imports material from a codebase or from DOCX, PPTX, and XLSX files. Finished work can be exported to PPTX (PowerPoint), PDF, or HTML. It can also be handed off to Claude Code or sent to other apps the user works in. Every artifact, meaning each piece of work created, gets a share link that is private by default until the user is ready.